Marta, a postdoc in a plant biology lab, came back from three months of fieldwork and found that the research desktop app she had relied on no longer worked. She wanted to know where her tool went and whether her earlier work was lost.

The app she remembered was the standalone Claude Science desktop app, and it has closed. Claude Science has moved into Claude, where it is now something to turn on instead of a separate program. Marta continues by turning on Claude Science inside Claude.

For her earlier work, people who used the old app can add their work to Claude at claude.ai/move-claude-science. Marta opens that address to bring her work over. A migration FAQ also exists for former users of the app who have questions about the move.